When may a client stop consuming events from a Claude Managed Agents session? It may stop once the session has terminated, or once the session is idle and is not waiting for the client to answer something. In event terms, that means breaking on `session.status_terminated`, or on `session.status_idle` when `stop_reason.type` differs from `requires_action`. One idle reason calls for a decision: after `budget_reached`, nothing but a budget update gets the session moving again, so a client with no plan to change or remove the budget exits the loop. This rule is called the idle-break gate.